**Q: I thought prompt caching applied to any request once it was switched on. I tested with a quick "hello" chat on Claude Opus 5.5 through the Messages API, and both cache numbers are zero. Did I configure it wrong?**

Your setup may be fine, because short requests aren't cached. On Claude Opus 5.5 (`claude-opus-5-5`), a request needs at least 512 tokens, and the system prompt counts toward that total.

Until the conversation reaches that length, both cache counts in the response's `usage` field show 0: `cache_read_input_tokens` (tokens read from the cache) and `cache_creation_input_tokens` (tokens written to it). Test again with a longer conversation, and include `cache_control` in every request, since the API doesn't remember it from earlier ones.